**Resuming a saved conversation with a shorter tool list**

We reload old Claude Messages API conversations so users can ask follow-up questions. Some histories used async tools, but every job in them ended long ago. My follow-up request sends a trimmed `tools` array. Surely the wait tool only matters for live work?

**Answer:** The rule depends on what is in `messages`, whether or not work is live. If the history contains a running result (a `tool_result` with `status: "running"`) or a late result (a further `tool_result` sent afterward for that same call), the request must have a wait tool entry in `tools`. That remains true after every call has ended. Keep `{ "type": "wait_20261101", "name": "wait" }` in the trimmed list, and use a model that supports async tools: Claude Opus 4.8 or newer.